**Chat sharing is on, so why can't this chat be shared?**

*"Share chats is enabled for our Team org, yet a teammate can't share a conversation where Claude ran code on a spreadsheet. Bug?"*

Probably not a bug. In the unified Claude experience (Chat and Cowork unified), a task that runs code or works with files continues in an Anthropic-managed cloud environment. Once a chat has used its cloud environment, Share chats alone isn't enough.

Such a chat can be shared only when both **Share chats** and **Share cloud sessions** are on. You'll find the two settings in Organization settings > Data and privacy. Check whether Share cloud sessions is off, since that would block sharing in the case you describe.